**The `?tab=history` view of Workload identity**

`https://platform.claude.com/keys/workload-identity?tab=history` opens the authentication history page in the Claude Console, which holds the deny reason for a refused Workload Identity Federation (WIF) token exchange. WIF lets a workload trade a signed identity token for a Claude API access token. A developer needs this page because the refusal itself explains nothing: it arrives as an opaque HTTP `401` `authentication_error` whose message reads only `Authentication failed`.